A web freelancer is adjusting a page for a client whose brand color is red. She considers reusing the page's error color as the brand color and needs to know which colors are meant to change.

The artifact style guide of Anthropic's small-business plugin defines its house default palette as CSS custom properties, called tokens, including these:

```css
--ink: #17211F;        /* primary text, warm near-black */
--paper: #F4F3EE;      /* page background, cool stone, not cream */
--paper-raised: #FFFFFF; /* card surfaces sitting on --paper */
--line: #DEDCD1;       /* hairline borders and rules */
--accent: #0B6B5C;     /* primary accent — confident ledger-teal */
--amber: #B9781F;      /* secondary accent — "review this" signal */
```

These palette tokens are overridden with brand colors when the brand is known. The semantic tokens `--good`, `--warn` and `--critical` are a separate group. The guide keeps them apart from the accent and says they are never repurposed for branding, so `--critical` is not available as her client's brand red.